**On-call runbook: first replies are slow although the warmer ran**

This runbook applies to an interactive service that pre-warms the Claude API prompt cache. The pre-warm is a `max_tokens: 0` request that writes the shared prefix to the cache before a user arrives.

**Step 1: confirm the miss.** Find the first real request after the warm-up and read its `cache_read_input_tokens`. That field tells you whether the warmed entry was read.

**Step 2: measure the gap.** A pre-warmed entry expires on the normal TTL (time to live). If more than 5 minutes passed on the default cache with neither a real request nor another warm-up, expiry is enough to explain the miss. For traffic with idle gaps longer than the TTL, schedule the warm-up at least every 5 minutes, or switch to `ttl: "1h"` and re-warm less often. Traffic that arrives more often than every 5 minutes keeps the cache warm without a schedule.

**Step 3: compare settings.** Put the warm-up payload next to a production payload and compare thinking and effort. The API renders both into the prompt, so differing values can leave an entry that production never hits. With adaptive thinking the repair is to copy the values: if production sends `thinking={"type": "adaptive"}` and `output_config={"effort": "high"}`, the warmer sends exactly those.

**Step 4: check for extended thinking.** If production uses `thinking.type: "enabled"` (accepted only on Claude 4.6 and earlier models and on Claude Mythos Preview), the warmer cannot copy it, because `max_tokens: 0` rejects that setting. Whether the warm-up helps anyway depends on where the model renders its thinking configuration, and this is not documented model by model. The reading from step 1 is the evidence to go by.